# Troubleshooting: Claude isn't using my skill

**Symptom:** You added or created a Claude Skill, a packaged approach to a task, but Claude's reply doesn't seem to follow it.

**Confirm whether the skill loaded.** Look in Claude's thinking for "Reading [your skill's name]". A skill named QBR, for example, appears as "Reading QBR skill". That line is the sign that Claude loaded the skill.

**Cause 1: the request didn't match the skill.** Claude loads an added skill automatically when the task you describe refers to the skill's name or description. If the "Reading" line is missing, your wording and the skill didn't line up. Adjust either the task you described or the skill's name or description, or mention the skill by name in your message, and then try again.

**Cause 2: a required setting is off.** Every plan from Free through Pro, Max, Ultra, Team and Enterprise includes Skills, but all of them depend on Code execution and file creation being turned on. The reason is that Skills run in Claude's secure sandboxed computing environment. Where to look depends on your plan:

| Plan | Who handles it | Location |
|---|---|---|
| Free, Pro, Max, Ultra | You | Settings > Capabilities |
| Team, Enterprise | An organization Owner | Organization settings > Plugins & skills, Policy tab |

Members of a Team or Enterprise organization should ask an Owner about two items, because the Policy tab governs both Code execution and file creation and Skills.